The Juro contracts listing in the Claude marketplace makes three claims about connecting Juro's MCP server with Claude. Juro says the connection helps teams agree contracts faster. It also says the connection brings "the power of the world's leading frontier AI lab into your contract repository," and that it lets business colleagues work in their AI platform of choice. These are Juro's own claims about its product.